**Q: `/background` and `/fork` in Claude Code are the same thing, right?**

They differ in what goes to the background. `/background` sends the current conversation itself into a background session and frees your terminal. `/fork` sends a copy of the conversation there, and you keep working in the original.

Pick `/background` when you want your terminal back and Claude should carry on without you. Pick `/fork` when you want a second line of work to start from the same conversation while you stay where you are. A background session is a full Claude Code conversation that keeps running without a terminal attached, and you manage it in agent view (`claude agents`, research preview). If agent view is turned off, `/fork` starts a forked subagent instead of copying the session.